The downtime record contract of Anthropic's claude-for-manufacturing plugin leaves `reason_code` unnormalized for a stated reason. When a plant's reason codes are inconsistent, or heavily weighted to "Other", that is a coverage problem, and reporting it as a finding is the job of the consuming skill, `daily-production-report`. The producing skill, `breakdown-diagnosis`, is not meant to clean the codes up quietly, since "Normalizing on emit would destroy the signal." A record with no `reason_code` gets the same treatment: the report degrades, meaning it carries on while stating the coverage problem.